A paralegal receives a contract drafted by another firm and asks how Claude should go about changing it. The docx skill, an example set of SKILL.md instructions in Anthropic's guide "How to create Skills," answers with a workflow decision tree. Reading or analyzing content calls for text extraction or raw XML access. A new document follows the "Creating a new Word document" workflow. One's own document with simple changes uses "Basic OOXML editing." For someone else's document, the "Redlining workflow," which plans tracked changes before implementing them, is the recommended default. For legal, academic, business, or government documents, that workflow is required. Her contract is both someone else's and legal, so the skill directs Claude to redlining as a requirement rather than a recommendation.